**The External Storage `activate` call (Admin API, Python SDK)**

`activate` asks Anthropic to check the setup of a bucket you registered for customer-owned storage, part of Enterprise Frontier Safeguards (beta) on Claude Platform. It takes the ID of an External Storage, which is Anthropic's record of your bucket, and the request carries no body. When all checks pass, `storage.status.type` reads `available`.

```python
client = anthropic.Anthropic()

storage = client.beta.organization.external_storage.activate(
    "estrg_01SDCCSbTxrXDpWc1phhtcfK"
)

print(f"status: {storage.status.type}")
```